**Handover note for the on-call rotation: our EFS buckets on Google Cloud**

You're taking over the Cloud Storage buckets where Enterprise Frontier Safeguards (EFS) keeps retained prompts and responses for our end customers. EFS is in beta, which Google Cloud calls Preview.

**Where alerts come from.** Each bucket has Pub/Sub notifications so that we don't miss a Safety Case to review or a Safety Notice. A new bucket needs the same treatment:

```bash
gcloud services enable pubsub.googleapis.com --project=BUCKET_PROJECT_ID

gcloud storage buckets notifications create gs://YOUR_BUCKET \
  --topic=efs-cases --event-types=OBJECT_FINALIZE \
  --object-prefix=review-cases/ --project=BUCKET_PROJECT_ID
```

Run the second command again with `--object-prefix=review-notices/`. A message on `efs-cases` can mean a new file or an updated one. Our on-call tool hears about it through a Pub/Sub subscription on that topic.

**What the key does.** We chose to create our own Cloud KMS key, which EFS treats as optional. If someone proposes disabling it, tell them both effects: access to the encrypted records is cut off, and end customers' requests stop. Also tell them its limit. Safety Cases and the readable text copies of flagged prompts and responses use the bucket's encryption, so our key doesn't protect them.

**How to sign in.** Saving buckets or keys goes through the Admin API, and a Console Admin API key can't do it. Use the `ant` CLI:

```bash
unset ANTHROPIC_API_KEY
ant auth login --profile admin --admin
export ANTHROPIC_AUTH_TOKEN=$(ant auth print-credentials \
  --profile admin --access-token)
```

The token is short-lived. When a call comes back with a 401 error, repeat the `export` command and retry the call.